An engineering manager at an online retailer has developers buried in code review and bug fixing, with an old system still waiting to be moved to a new codebase. He wonders whether an AI trial in his department would touch only small chores or the larger jobs too. Anthropic's Enterprise AI Transformation Guide says engineering teams undergo fundamental changes in their software development lifecycles as agentic coding solutions like Claude Code assist them. It lists code generation, reviews and debugging, and then goes further to what it calls more robust tasks, such as feature prototyping and code migrations. Both his daily backlog and his pending migration therefore fall within the uses the guide describes. Engineering is one of five functional areas the guide presents as popular choices for a pilot, alongside legal, marketing, finance and customer support.